Freshservice, as a plugin in the Claude marketplace, is presented in its listing as "an intelligent IT service management agent" that helps a team resolve issues faster and keep operations running smoothly. The listing names four tasks that users can carry out using natural language: fetching asset details, checking ticket statuses, assigning agents and automating routine IT workflows.